Three lines is the limit for a comment on a non-public symbol in the `ant` CLI's code; a comment on such a symbol that runs longer is reported in review as Important. A comment that merely restates what the code says gets the same label. Both conditions are stated in a single item of REVIEW.md, the file that instructs code reviewers in anthropics/anthropic-cli.